**Decision guide: the minimum Anthropic Go SDK version for model and Messages features**

Find the rows that your Go program depends on and take the highest version among them.

| What you need in `anthropic-sdk-go` | Added in | Released |
|---|---|---|
| `claude-haiku-5-5` | 1.79.0 | 2026-10-07 |
| Typed tool calls for the computer and browser toolsets | 1.79.0 | 2026-10-07 |
| Lifecycle stage fields and filter on `/v1/models` | 1.79.0 | 2026-10-07 |
| `line` on model objects | 1.79.0 | 2026-10-07 |
| Web search and code execution support in model capabilities | 1.79.0 | 2026-10-07 |
| `disabled` among the thinking types in model capabilities | 1.79.0 | 2026-10-07 |
| `All()` iterators on server-sent event (SSE) streams and auto-pagers | 1.79.0 | 2026-10-07 |
| `between_tools` among the thinking types in model capabilities | 1.82.0 | 2026-10-15 |
| The `speed` parameter and `usage.speed` in Messages | 1.82.0 | 2026-10-15 |
| A Console organization's usage-tier spend cap as a read-only spend limit | 1.82.0 | 2026-10-15 |
| SSE events with unrecognized names yielded to the caller | 1.83.0 | 2026-10-20 |
| `claude-fable-5-2` and `claude-mythos-5-2` | 2.8.0 | 2026-11-09 |

A model picker that filters `/v1/models` by lifecycle stage and shows which models support web search is covered by 1.79.0. Once that picker also has to display `between_tools` as a thinking type, the floor rises to 1.82.0, the release that also lets a request carry `speed` and a response report `usage.speed`. The last row is the only one on the 2.x line: SDK support for `claude-fable-5-2` and `claude-mythos-5-2` arrived after the major version change.